**Q: For Claude Managed Agents, at what level is inference geography decided: workspace, agent, or session?**

All three can play a part. The pin lives on the agent: setting `inference_geo` in the agent's model configuration fixes the geography that serves model requests for sessions running that agent. A session can depart from that pin through a per-session override, which you supply when the session is created. The workspace matters when the agent has no pin, since an unpinned agent follows the workspace's default inference geo on each request.

This differs from the Messages API, where `inference_geo` is added to individual requests. The values are `"global"` (any available geography) and `"us"` (US-based infrastructure only), and the parameter is supported on Claude 4.6 and later models.